**I thought going self-hosted meant I'd need to host the memory stores and their version history myself. Should I be provisioning storage for that?**

No. With Claude Managed Agents self-hosted sandboxes, Anthropic continues to host each memory store along with its version history. What you hold is a working copy under `/mnt/memory/`, which the Python, TypeScript or Go `EnvironmentWorker` downloads and syncs on an interval. That copy is yours for the duration of the session. If several sessions share one filesystem, setting permissions and isolating them from one another is your responsibility. The `ant` CLI worker doesn't mount memory stores, and self-hosted sessions on Claude Platform on AWS or Claude Models on Google Cloud (Anthropic managed) can't use them.